The sector-overview skill in Anthropic's anthropics/financial-services repository opens with a step called Define Scope, which settles five items. Sector or subsector asks which industry is covered and how narrowly it is defined. Purpose is a client report, internal research, pitch material or idea generation. Depth is either a high-level overview of 5-10 pages or a deep dive of 20-30 pages. Angle is a neutral landscape or a thematic thesis such as "AI infrastructure buildout". Universe asks whether to cover public companies only or to include private ones.